Before every session with Claude Cowork, a finance operations lead exports reports from the company's systems, saves them and drags them over by hand. She would rather have Cowork reach those systems itself, though she wants to decide what it can touch. Connectors answer both wishes. A connector links Cowork to a tool the team already uses, so that Cowork works directly with that system.

To set one up, she navigates to Customize → Connectors in Cowork and connects the tool she needs. NetSuite, Google Drive and Microsoft 365 are examples suited to finance work. Permissions and access stay under her control. Cowork is more powerful once connected this way, since it can work with the systems directly.